`await browser.toolResult(call)` appears inside the `for` loop of Anthropic's TypeScript example for running the beta browser toolset without the tool runner. `browser` is the driver and `call` is one `tool_use` block. Each call is awaited in order before the next one starts, and its result is tested for failure:

```typescript
const result = await browser.toolResult(call);
failed = result.is_error === true;
results.push(result);
```

Here `failed` is the turn's boolean and `results` its array of answers. The matching Python example calls `browser.tool_result(call)` with no `await`.